A weekly spreadsheet for a city-transit help bot sorts turns into "our prompt changed" and "the cache entry was missing". Some rows fit neither column, and the analyst has been forcing them into one based on the number of cached tokens read.

Those rows need a third column. Cache diagnostics, which compares consecutive Claude Messages API requests, can be read against `usage.cache_read_input_tokens` only when a comparison result exists. Three outcomes carry none:

- `cache_miss_reason` of type `previous_message_not_found`: no stored fingerprint exists for the supplied `previous_message_id`, so nothing was compared. It is not evidence that the request changed.
- Type `unavailable`: no comparison was produced either.
- `cache_miss_reason: null`: the comparison is still pending, so check the next turn.

For all three, a high or low cache read count says nothing about whether the prompt differed from the previous one.